Tomás, a technical writer, heard from a friend at another company that a newer Claude model was selectable in the desktop app. He opened the list of models on his own work computer, found nothing new, and asked IT what was wrong.

The model was Claude Fable 5. Claude Desktop v1.17377.2 (2026-07-01) added it to the model picker, the menu for choosing a model, on third-party (3P) deployments. The addition held only for organizations with access to the model.

That gave IT two things to check. One was the app version, since v1.17377.2 was the release that put Claude Fable 5 in the picker. The other was whether the organization had access to Claude Fable 5, because the update added the entry for those organizations only. Tomás's computer turned out to be on v1.17377.1 from the day before.